**I'm scripting a smoke test for a fresh EFS setup. What counts as a pass?**

A pass is a new file in your bucket. For Enterprise Frontier Safeguards (EFS, in beta) on Claude Models on Google Cloud (Google managed), send one test request ahead of any real traffic, then list the `slab/` prefix:

```bash
gcloud storage ls --long --recursive gs://YOUR_BUCKET_US/slab/
```

The file should arrive within a few minutes, so give the script that much time before it reports a failure.

If the request itself fails with `storage_bucket_required`, have the script point to two checks: whether the bucket for that region has the status `active`, and whether EFS is turned on for the project.